The Claude Plugins API has no request that starts a new content scan, and reading a version never triggers one. Two routes produce a fresh scan of the same files. For an organization-owned plugin in a `manual` marketplace, upload the files as a new version, which gets its own scan. Alternatively, use the retry in claude.ai if one is offered. That retry scans the waiting version or, when there is none, the served version, and it cannot scan any other version. Contact support when neither route is open.